The earnings-analysis skill, part of the earnings-reviewer agent plugin in Anthropic's anthropics/financial-services GitHub repository, has a workflow reference (`references/workflow.md`) that closes with two phases. Phase 4, Report Creation, is budgeted at 2-3 hours and contains Steps 13 and 14: building the DOCX report and optionally updating an XLS financial model. Phase 5, Quality Check & Delivery, is budgeted at 30 minutes and contains Steps 15 and 16: the pre-publication checklist and the handover of files to the user.